Viewing a share in the Zoom Video SDK for Windows can be done in two ways. To display it in a window, call `shareAction->getShareCanvas()->subscribeWithView(hwnd, aspect)`. To receive raw share data instead, call `shareAction->getSharePipe()->subscribe(res, delegate)`. One condition applies to both calls and is flagged with a warning in the partner-built Zoom plugin's guide: the `shareAction` object has to be the `IZoomVideoSDKShareAction` received in the `onUserShareStatusChanged` callback.